On a test page, a bike-rental company's "Continue with Claude" button looked right. Once moved into the site's menu, it turned teal and uppercase like the links around it.

A rule in the site's own style sheet, such as one for `.nav a`, can override the styles of the Claude button, which is an `<a>` element with the `claude-button` class. The button then no longer matches the design required for Claude Platform OAuth, where only the size and the choice of light or dark may change. The fix belongs in the site's rule: write it so that it skips elements with the `claude-button` class.

```css
.nav a:not(.claude-button) {
  color: teal;
  text-transform: uppercase;
}
```

Any other site rule that matches the button needs the same treatment. Claude Platform OAuth is prerelease beta software; it can change and might not be suitable for production use.